Rolling out Claude Enterprise at a manufacturing firm, Ingrid has handed setup chores to several colleagues. Single sign-on went first to one engineer and later, she thinks, to another. Her sticky notes no longer tell her who holds it.

The Compliance API keeps this history. Whenever a step of the Claude Enterprise admin setup checklist is delegated to a teammate, the activity feed records `admin_setup_checklist_step_delegated`. The teammate can be an organization member or an email address that has not joined the organization yet.

```http
GET /v1/compliance/activities?activity_types[]=admin_setup_checklist_step_delegated
```

The `step` field names the checklist step, for example `enable_sso` or `verify_domain`. A new delegation replaces any earlier delegation of that step, so Ingrid looks at the `enable_sso` record with the latest `created_at`. She also checks for `admin_setup_checklist_step_delegation_cancelled`, which records a cancelled delegation.